Fourteen webinar dates were announced by Anthropic across three months, with more to come. September had one, Notion on Sept. 25. October had eleven: RingCentral on Oct. 1, Zoom on Oct. 8, monday.com on Oct. 12, Expensify on Oct. 13, Apollo on Oct. 15, HubSpot on Oct. 20, Gusto on Oct. 21, Zapier on Oct. 22, Xero on Oct. 27, Clay on Oct. 28, and TikTok on Oct. 29. November had two, Alignable on Nov. 5 and Atlassian on Nov. 17. Together they formed the Claude for Small Business partner webinar series.